**Error code `organization_type_not_supported`**

`organization_type_not_supported` is an error code that the Claude API endpoint List RBAC Roles (`GET /v1/organizations/rbac_roles`) can return with HTTP status 400. It means that the endpoint does not support the type of the organization making the call. The RBAC Roles API supports Claude Enterprise organizations only. The code is found in the response body as the value of `error.details.error_code`.